**We're on Claude Platform on AWS. Do I create a workspace with the usual api.anthropic.com URL and a bearer token?**

No, Claude Platform on AWS uses a regional AWS host and AWS SigV4 request signing. Call the beta Create Workspace endpoint like this:

```bash
curl https://aws-external-anthropic.$AWS_REGION.api.aws/v1/organizations/workspaces \
    -H 'Content-Type: application/json' \
    -H 'anthropic-version: 2026-10-21' \
    --aws-sigv4 "aws:amz:$AWS_REGION:aws-external-anthropic" \
    --user "$AWS_ACCESS_KEY_ID:$AWS_SECRET_ACCESS_KEY" \
    -H "x-amz-security-token: $AWS_SESSION_TOKEN" \
    -H "anthropic-workspace-id: $ANTHROPIC_AWS_WORKSPACE_ID" \
    -d '{
          "name": "Workspace Name",
          "display_color": "#6C5BB9"
        }'
```

Curl's `--aws-sigv4` option signs the request using the access key ID and secret access key passed through `--user`. The session token travels in the `x-amz-security-token` header, and `anthropic-workspace-id` carries `$ANTHROPIC_AWS_WORKSPACE_ID`. Your Region appears in both the hostname and the signing string.